A teaching assistant named Oskar is packaging a Python research agent, built on the Claude Agent SDK, for a university lab. He needs to know which folders belong in the image and in what order.

The Dockerfile in the Claude Cookbook recipe "Hosting your agent" gives him the layout. After the system packages are installed, it continues like this:

```dockerfile
WORKDIR /app
COPY hosting/requirements.txt ./hosting/requirements.txt
RUN pip install --no-cache-dir -r hosting/requirements.txt
COPY research_agent/ ./research_agent/
COPY utils/ ./utils/
COPY hosting/server.py hosting/run_once.py hosting/entrypoint.sh ./hosting/
RUN chmod +x hosting/entrypoint.sh && touch hosting/__init__.py
```

Python dependencies come first, then the agent and its utilities, then the three hosting files, and the final step makes `entrypoint.sh` executable. Since `research_agent/` and `utils/` sit outside `hosting/`, Oskar builds from the parent directory `claude_agent_sdk/` with `docker build -f hosting/Dockerfile -t research-agent .`.